**Q: Is Claude Code in the "Building with the Claude API" course?**

Yes, Claude Code appears in the section titled "Anthropic apps - Claude Code and computer use" of that Claude Academy course. The section has four lessons: "Anthropic apps", "Claude Code setup", "Claude Code in action" and "Enhancements with MCP servers". MCP is short for Model Context Protocol, which has its own section immediately before this one. If you came for Claude Code, the two lessons named after it cover setup and Claude Code in action. "Agents and workflows" is the section that follows.